How does tres-erp-rule-suggestions decide which inventory account things go to?

It asks you. In Step 4 of the tres-erp-rule-suggestions skill in the TRES Finance plugin for Claude Code, Claude confirms the inventory strategy it determined in Step 2, and the walkthrough depends on the organization's cost basis mode. In `by_asset` mode, where inventory is tracked per asset across the whole organization, Claude goes through the asset classes, groups similar assets, and asks which inventory account each one maps to. In `by_wallet` mode, where inventory is tracked per wallet, it goes through the wallets, grouped by purpose, and asks the same question about each.